**`Your Zed keymap isn't a readable list of keybindings`**

The message `Your Zed keymap isn't a readable list of keybindings, so it was left unchanged.` appears when Claude Code's `/terminal-setup` command opens Zed's `keymap.json` successfully but can't parse it as an array of keybinding blocks. The parser already allows `//` comments and trailing commas, so those aren't the cause. Fix the syntax error in the file, or change its top-level value to an array, and then run `/terminal-setup` again.